**Our research preview MCP tunnel in Claude Enterprise has a Beta badge and something leaked. Which response do I follow?**

The **Beta** badge doesn't decide that. Open the tunnel's page from **Organization settings > Tunnels** in claude.ai and look at its banner or token. If the page says "Use connect tokens for this tunnel" or shows a **Beta token**, it has a dedicated response made of three cases:

1. The Beta token could be exposed.
2. A Tunnels API key, cluster, host, or Owner's account could be exposed.
3. Anything else could be exposed.

These cases aren't alternatives. Work through every one that matches your incident, so a leak of both the Beta token and a host calls for the first two. A page whose banner reads "This is a beta tunnel" uses different steps.